# Worked example: a Python agent that ships with its own plugin

Suppose a Python script that uses the Claude Agent SDK keeps a Claude Code plugin beside it, in `plugins/my-plugin`, and the plugin defines a skill named `greet`. The goal is to run that skill and allow at most three turns.

**Locating the plugin.** `Path(__file__).parent` is the folder that contains the script, so `Path(__file__).parent / "plugins" / "my-plugin"` points at the plugin's root. The `path` entry is passed as a string, which is why the code wraps it in `str()`.

**Naming the skill.** Plugin skills are namespaced automatically with the plugin name, which prevents conflicts. The skill's full name is therefore `my-plugin:greet`, and the prompt that invokes it is `/my-plugin:greet`.

**Capping turns.** In `ClaudeAgentOptions` the limit is `max_turns`, set right next to `plugins`. The TypeScript SDK spells the same option `maxTurns`.

```python
import asyncio
from pathlib import Path

from claude_agent_sdk import AssistantMessage, ClaudeAgentOptions, TextBlock, query


async def main():
    plugin_path = Path(__file__).parent / "plugins" / "my-plugin"

    options = ClaudeAgentOptions(
        plugins=[{"type": "local", "path": str(plugin_path)}],
        max_turns=3,
    )

    async for message in query(prompt="/my-plugin:greet", options=options):
        if isinstance(message, AssistantMessage):
            for block in message.content:
                if isinstance(block, TextBlock):
                    print(f"Assistant: {block.text}")


asyncio.run(main())
```

**Reading the reply.** The `async for` loop receives every message of the session. Two `isinstance` checks narrow them down: the first keeps `AssistantMessage` objects, and the second keeps the `TextBlock` items in `message.content`, whose `text` attribute is printed.